**Last I checked, restarting Claude Code wiped all subagent names, so messaging by name always failed. Still true?**

That describes versions before Claude Code v2.1.299. In those versions no name survived a restart, and a send by name was refused even when the agent ID still worked.

From v2.1.299, some names survive when you restart and resume the session. Names that Claude gave from the main conversation since that conversation's last compaction are kept. A name given before that compaction is not, and for that subagent you give Claude the agent ID instead. These rules don't cover a subagent that launched as an agent team teammate, which falls under the agent team limitations.